Just as a wedding app's seating optimizer finishes, the bride types a new question. The developer now has three things to send Claude: the end of its pause, the seating plan, and her text.

Async tools on the Claude Messages API put all three in the next `user` message. The `wait` call gets an ordinary `tool_result` block, which can't have `status: "running"`. The late result, a further `tool_result` with the `tool_use_id` of the earlier optimizer call, goes in the same message. The user's text comes last, after any late results:

```json
{
  "role": "user",
  "content": [
    { "type": "tool_result", "tool_use_id": "toolu_02", "content": "A result arrived." },
    { "type": "tool_result", "tool_use_id": "toolu_01", "content": "Job seat-12: 18 tables assigned." },
    { "type": "text", "text": "Can my cousins sit near the band?" }
  ]
}
```

Here `toolu_02` is the `wait` call and `toolu_01` is the optimizer call. A final result needs no `status`.